**`tool_runner` and older releases of the `anthropic` package**

`client.beta.sessions.events.tool_runner`, the Claude Managed Agents session tool runner, should be used from the latest Anthropic Python SDK. The reason concerns permissions: an older runner can run a custom tool call that was denied. A project that pins the `anthropic` package to an earlier release should move to the newest one before handing custom tool execution to the runner.